**Q: Launch is close and I have no time to re-read our plan. Can Claude Tag tell me whether it covers the EU rollout, with more than a bare "yes"?**

It can. In Slack, point Claude Tag at both the document and the question, then ask for a quote:

```text
@Claude does the launch plan cover the EU rollout? Quote the relevant section if it's there.
```

The phrase "Quote the relevant section" is what turns a yes/no reply into evidence, because you get the document's own wording in the thread. For a plan stored in Google Drive, Notion or Confluence, the channel must have a "Knowledge and docs" connection so Claude can search there.